**Size limits of `allowed_domains` and `blocked_domains`**

`allowed_domains` and `blocked_domains`, the host lists for the `web_search` and `web_fetch` tools in Claude Managed Agents (beta header `managed-agents-2026-04-01`), share the same size rules. A list holds 1 to 64 domains, and each domain is 1 to 255 characters long. No domain may appear twice in one list. `www.example.com` and `example.com` count as different domains, so listing the pair is not a duplicate.